**Q: I clicked Add on a suggested plugin just to try it. It goes away when this session ends, right?**

It doesn't. When you select **Add** on a plugin that Claude suggested in a Claude Code cloud session, the plugin is enabled for your whole claude.ai account, and it remains enabled once the session is over. Getting rid of it takes a deliberate step:

1. Open the plugin you added from the suggestion card in the conversation.
2. Select **Manage**, which takes you to that plugin's page on claude.ai.
3. Remove the plugin on that page.

Until you do that, the plugin stays turned on for your account.